**Claude Academy: A Short Briefing**

Claude Academy is a website for learning about Claude and about AI. According to the Claude changelog entry titled "Claude Academy is now available," it is generally available at academy.claude.com. The site gathers three things in a single place on the web: courses, tutorials and completion badges.

**What it replaced.** Before Claude Academy, the learning material was divided among several locations. Courses ran on a separate course site of their own. Other material was spread across claude.com and Anthropic's docs, so a learner had more than one place to look.

**What happened to the older address.** The address anthropic.com/learn now redirects to Claude Academy. A person who types that address or follows a link to it is sent on to the Academy.

**Who can use it.** The courses and tutorials are open for anyone to browse on the web, and no sign-in is needed for that. Two features do depend on an account: tracking progress and earning completion badges. To use either of them, a learner selects Sign in and uses a Claude account.

**Key addresses.** The Academy itself is at academy.claude.com, and anthropic.com/learn redirects to it.